**Decision Guide: Choosing a Starting Path from a Retail AI Readiness Score**

Anthropic's Enterprise AI Transformation Guide for Retail links a retailer's first AI moves to a self-assessment total. To get the total, score each of the matrix's eight dimensions from 1 to 6 and add the results. The dimensions cover executive commitment, customer data infrastructure, omnichannel integration, merchandising and planning systems, peak season resilience, brand and content governance, the vendor and partner ecosystem, and store technology readiness. Within a dimension, 1-2 is labeled "Building foundation," 3-4 "Growing capability" and 5-6 "Transformation ready."

**If the total is 8-15 points,** the organization is at Building Readiness. The guide says to secure executive sponsorship and unify customer data first, and only after that to launch a single controlled pilot.

**If the total is 16-31 points,** the band is Moderate Readiness. Here the recommendation is to begin with 2-3 strategic pilots in content generation or customer service, while modernizing data infrastructure at the same time.

**If the total is 32-48 points,** the retailer has High Readiness. The guide advises launching a comprehensive transformation, with parallel pilots across customer experience, merchandising and operations.

| Total | Band | Pilots recommended |
|---|---|---|
| 8-15 | Building Readiness | One controlled pilot, after the groundwork |
| 16-31 | Moderate Readiness | 2-3 strategic pilots |
| 32-48 | High Readiness | Parallel pilots across three areas |

Data work differs between the lower two bands: it comes before the pilot at Building Readiness and runs alongside the pilots at Moderate Readiness.